**Manual mode: Bash, WebFetch, and WebSearch**

Manual mode is the Claude Code permission mode that asks before most shell and network activity. Bash commands require approval unless they belong to a built-in set of read-only commands. WebFetch requires approval unless the domain is in a built-in set of preapproved documentation domains. WebSearch requires approval, with no such built-in set listed. Switching to another permission mode changes which of these tools prompt, and auto mode hands the review of actions to a classifier instead of you.